An application that runs on a 4-series Claude model can use Messages API streaming, meaning incremental delivery of the response, if its model is among six supported IDs. For Haiku, the ID is `claude-haiku-4-5-20251001`. For Sonnet, it is `claude-sonnet-4-6`. Opus accounts for the remaining four: `claude-opus-4-5-20251101`, `claude-opus-4-6`, `claude-opus-4-7` and `claude-opus-4-8`.